The /org-voice-guide skill in Claude for Nonprofits, used in Claude Cowork, puts an organization's voice in writing: its style and tone, what it calls the people it serves, and how it asks for support. Claude looks for an existing voice guide first. If there isn't one, it builds a guide from the organization's existing materials and asks questions to fill in the rest. It also marks which guidelines are its own suggestions. The purpose is for every draft to sound like the organization, whoever writes it.